Half the tickets sent to a bike-share operator's maintenance agent are hard, such as redesigning the dock-sync service. The other half are trivial renames. The agent runs on Claude Opus 4.8, and an engineer proposes forcing it to check with a stronger model before touching any file.

With the advisor tool (beta, tool type `advisor_20260301`), the executor model doing the work consults a higher-intelligence advisor model. Anthropic's Opus checkpoint block is the system prompt text that makes this consult mandatory before the first change.

On a ticket mix like this one, expect little overall movement. In Anthropic's testing, a close variant of the block raised pass rates on under-calling tasks by roughly 7 to 10 percentage points, but it also made Opus over-call on tasks whose first action needs no planning. The net effect on a mixed workload was roughly flat. The block belongs only where skipped, useful consults have been observed.